Reviewing a long refactoring conversation, Lucía spins her mouse wheel and watches Claude Code creep upward one line per notch. She expected her terminal to decide how far each notch moves.

She is using fullscreen rendering, where Claude Code scrolls the conversation itself rather than leaving it to the terminal. The speed is therefore set in Claude Code. Running `/scroll-speed` lets her raise the number of lines per notch and save it. Setting the `CLAUDE_CODE_SCROLL_SPEED` environment variable is the alternative.

Her teammate works in the JetBrains IDE terminal, which is the exception. There, Claude Code applies its own scroll handling, and neither `/scroll-speed` nor `CLAUDE_CODE_SCROLL_SPEED` takes effect. Pressing `PgUp` and `PgDn` is a way to move faster without changing the speed, since each press scrolls half a screen.